A browser window asking for Gmail sign-in and permissions appears the first time the Accounting Email Listener is launched. This Python script, from the email-agent demo of the anthropics/claude-agent-sdk-demos repository, is started by running `source venv/bin/activate` and then `python accounting_email_listener.py`. Once permissions are granted, the listener stores the authentication token so later runs can use it. That stored token is sensitive and has to stay out of version control; it lives in the file `token.pickle`.